`Content-Type` is a required header on raw HTTP requests to the Claude API, and it takes the value `application/json`. It states that the request body is JSON. With cURL, the header is added through the `-H` flag, and the JSON body itself is passed with `-d`:

```bash
curl https://api.anthropic.com/v1/messages \
  -H "Content-Type: application/json" \
  -H "x-api-key: $ANTHROPIC_API_KEY" \
  -H "anthropic-version: 2026-10-21" \
  -d '{
    "model": "claude-opus-5-6",
    "max_tokens": 16000,
    "messages": [{"role": "user", "content": "Hello"}]
  }'
```